An admin page for a yoga-studio booking assistant should list only the Claude models that can view images. Expecting results to arrive in batches, the developer has started writing a loop to fetch one batch after another and glue them together.

That loop is unnecessary. In the Python SDK, `client.models.list()` calls the Claude Models API and returns a page object that auto-paginates, meaning further pages are fetched as the object is iterated. Filtering is a list comprehension placed directly over the call:

```python
vision_models = [m for m in client.models.list()
                 if m.capabilities and m.capabilities.image_input.supported]
```

The `.data` attribute should not be used for this; iterate the page object itself. The test `m.capabilities and` protects against a `None` value. If the admin page later moves to TypeScript, the TypeScript SDK has the same method names and also auto-paginates on iteration.